**Anatomy of a `user.custom_tool_result` event**

`user.custom_tool_result` delivers a custom tool's output to a Claude Managed Agents (beta) session. Two fields do the work. `custom_tool_use_id` (Java: `customToolUseId`; PHP: `customToolUseID`; C# and Go: `CustomToolUseID`) takes the ID of the `agent.custom_tool_use` event being answered, and `content` takes the output as content blocks. In this Python example, `call_tool` is your own function, fed with the name and input from the call event:

```python
client.beta.sessions.events.send(
    session.id,
    events=[
        {
            "type": "user.custom_tool_result",
            "custom_tool_use_id": event.id,
            "content": [
                {"type": "text", "text": call_tool(event.name, event.input)}
            ],
        },
    ],
)
```